# Worked example: swapping credentials on a copied client

Suppose an application builds one Claude API client and derives a second that authenticates differently. The behavior below is that of the Anthropic Python SDK v2 and TypeScript SDK v1, which use API version `2026-10-21`.

## TypeScript: from a key to a token

```typescript
const client = new Anthropic({ apiKey });
const tokenClient = client.withOptions({ authToken });
```

`tokenClient` holds only the token. `withOptions` replaces the credential of the client being copied, so adding `apiKey: null` beside `authToken` is no longer needed.

## Python: from a profile to a key

```python
client = Anthropic(profile=profile)
keyed = client.with_options(api_key=key)
```

The key displaces the profile even though the two are different kinds of credential, and `copy()` works the same way. If the profile supplied a base URL or headers, `keyed` loses them, because settings from the old credential's config or profile give way to the new credential's. Had the application passed a base URL itself, that URL would carry over.

## Moving the same code to a cloud platform client

Platform clients differ from the base client. In Python, giving `AnthropicAWS` both `api_key` and `auth_token` raises nothing, and the key is what gets sent.

TypeScript is stricter. The AWS, Bedrock and Foundry clients, along with `AnthropicVertex`, take only their platform's credentials and throw an `AnthropicError` for any other credential option, matching what `AnthropicGoogleCloud` did already. `apiKey: null` has a use here: on the AWS and Bedrock clients it clears the key, and the client then signs with AWS credentials. Code that read the key of an `AnthropicBedrock` client from `client.authToken` in v0 must read `client.apiKey` in v1.